**Sample message to an Anthropic account team, with notes**

Several points in Claude Platform's zero data retention (ZDR) setup require a platform to ask Anthropic before acting. The message below comes from an imagined company that wants to offer ZDR to its end customers, meaning the customers of its own product.

> We're preparing to accept the Platform Zero Data Retention terms and have four questions.
>
> 1. One of our business units has only non-promptable offerings. Does it need these terms?
> 2. On Claude Models on Google Cloud (Google managed), the Verification Portal doesn't show the terms. Which project should we link?
> 3. The portal offered to link our organization to another one. Should we proceed?
> 4. You gave us a later date for one model. Do we have to accept the terms ahead of it?

**On question 1.** A platform with only non-promptable offerings might not need the terms. The same is true of a platform that accepted ZDR terms earlier.

**On question 2.** Missing terms are always a reason to ask. On the Google managed offering, a project might first have to be linked for **Customer use**, and the account team says which one. On the Anthropic managed offering, an admin opens the Claude Console from Google Cloud and clicks **Open Verification Portal** on the Grants or Programs page.

**On question 3.** The platform can't undo a link between organizations itself, so it leaves the offer unanswered until the account team replies.

**On question 4.** Normally the eligibility steps are finished before an end customer is offered ZDR on the covered models. A later date from Anthropic replaces that deadline for the one model it names. Acceptance of the terms might still be required before that date.